**My Rust port can't find the error code that the Python version read**

*Our Python tool searches a failed call's error text for `error_code`. I ported it to Rust line by line, and the search turns up nothing on refused storage requests.*

Rust is the one SDK that works differently here. When the Admin API refuses an Enterprise Frontier Safeguards (EFS, in beta) customer-owned storage request, the Python, TypeScript, C#, Go, Java, PHP, and Ruby SDKs fail the call with an error whose text holds the whole response body. That body is where your Python tool finds `error.details.error_code`.

In the Rust SDK, the error's text doesn't hold the body. Drop the text search and call `error_code()` on the API error instead.